**One growing assistant message instead of a growing history**

On the second or third attempt to finish a truncated answer from the Claude Messages API, the conversation does not need to gain extra turns. The collected text can go into a single `assistant` message, placed between the original prompt and a short request to carry on, so the list stays at three entries. This is a way to continue after the `max_tokens` stop reason. Text can go missing when Resumable Messages (beta) is enabled on the request.

```python
if response.stop_reason == "max_tokens":
    messages = [
        {"role": "user", "content": prompt},
        {"role": "assistant", "content": full_response},  # everything so far
        {"role": "user", "content": "Please continue from where you left off."},
    ]
```